A podcast app lets listeners question full episode transcripts. Its developer wants the first words of each answer to appear sooner and assumes that paying for the longer-lived storage option will buy extra speed.

With Claude prompt caching, which stores a prompt prefix so later requests can resume from it, the two lifetimes do not differ in speed. The default 5-minute cache and the 1-hour cache (`"ttl": "1h"` inside `cache_control`) behave the same with respect to latency. Either one generally improves time-to-first-token, the wait before output begins, for long documents such as a transcript. The developer therefore chooses by the gap between questions. A transcript reused more often than every 5 minutes stays on `{"type": "ephemeral"}`, and one reused less often than that but more often than hourly suits the 1-hour option.